**After staging: keeping the agreed access fixed**

A release manager has watched an agent settle into a stable set of hosts during testing. Before real work begins, she wants assurance that the list will not drift.

In the openshell-policy design in anthropics/claude-quickstarts (Claude Managed Agents tools in NVIDIA OpenShell sandboxes), this is the Run phase. It answers "is it held to what we agreed?" in three ways:

- Proposals, the agent's requests for new network rules, are off.
- `policy.yaml` changes only by a reviewed commit that CI proves.
- The dispatcher proves every sandbox.

Run follows Discover, the staging phase that works out what the agent needs. The step between them is manual: a person freezes the policy and narrows the ceiling to fit. The ceiling is the signed file stating the most network access that kind of agent may ever hold.